One helper function stores every secret for a museum's exhibit-loan agent, and it files each under a nickname such as "tracker" or "courier". The developer moving it to Claude Managed Agents asks what that nickname should map to.

The answer depends on the secret. A vault is the credential store of Claude Managed Agents, and Anthropic manages its contents on your behalf. It holds two categories, each looked up differently:

| Category | Types | Lookup key |
|---|---|---|
| MCP (Model Context Protocol) credentials | `mcp_oauth`, `static_bearer` | `mcp_server_url` |
| Environment variables | `environment_variable` | `secret_name` |

The tracker is reached as an MCP server, so its credential is keyed by that server's URL. The courier's command-line client reads a variable, so its `secret_name` is that variable's name. The helper needs two branches, and the vault is attached through `vault_ids` when the session is created.